Getting a signature-checking receiver to accept messages again after a Claude Security project move (beta, Enterprise plans) requires a fresh secret. That secret is displayed only once, so it must be copied right away and added to the receiver along with a Standard Webhooks check. Afterward, the webhook is switched on if it was off, and "Send test event" is clicked. The secret itself comes from opening Webhooks and choosing "Rotate signing secret."